**Maintaining conversation context with the Anthropic API**

Maintaining conversation context with the Anthropic API has two requirements:

- Manually maintain a list of all messages in your code.
- Send the complete message history with every request.

Both are needed because the API and Claude do not store any messages. The list preserves what has been said so far, and resending all of it on each call is how Claude gets to see the earlier exchanges when it answers a new question.